**Q: To run Claude in our CI on GitHub Enterprise Server, I just run `/install-github-app` like the tutorials show, right?**

Not on GitHub Enterprise Server (GHES). The `/install-github-app` command in Claude Code works only with github.com. Claude Code GitHub Actions, the option for running Claude in your own CI infrastructure, is still supported on GHES, but you have to set up the workflow manually instead of relying on that command. So the capability is available and only the shortcut is missing: skip `/install-github-app` and create the GitHub Actions workflow by hand for your GHES repositories. GHES support in Claude Code is available for Team and Enterprise plans.